**Claude Models on Google Cloud (Anthropic managed)**

Claude Models on Google Cloud (Anthropic managed) is the Claude API offered under a split arrangement: Anthropic operates the service, and Google Cloud handles the billing. Once an organization subscribes, it can connect Claude Desktop on 3P (Claude Desktop configured for third-party inference) to one of its Claude workspaces in the service. The subscription is the condition for making that connection.